Coming back to Claude for Government after a stretch of inactivity can mean finding a sign-in prompt in the browser tab or the Claude application. That happens because a session expires when it has been inactive for a set period. An agency or organization that wants a different period changes it with the **Session idle timeout** setting.